Claude Sonnet 3.7 (`claude-3-7-sonnet-20250219`) was one of two models that Anthropic retired on February 19, 2026; the other was Claude Haiku 3.5. All requests to Claude Sonnet 3.7 returned an error from then on, and the recommended upgrade was Claude Sonnet 4.6. The announcement covering both models added that researchers could request ongoing access through the External Researcher Access Program.